**Day to day, how do I give or take away a feature when we use SCIM?**

*Our Claude Enterprise groups come from our identity provider and are assigned to custom roles. When someone needs a feature, do I edit them in Claude?*

You handle it in the identity provider (IdP). To grant access, add the member to the appropriate IdP group; on the next sync they pick up the custom role assigned to that group. To revoke it, remove them from the IdP group, and the permission is removed on the next sync. Both changes wait for a sync, though clicking "SCIM sync" in the Groups section forces one immediately. Custom role permissions apply only to members whose role is set to "Custom."